An estimator should be able to check an extracted value without going back through the entire request-for-quote package. For that reason, every field on the intake form of the claude-for-manufacturing plugin carries its origin, down to file and page. Origins for header fields and commercial terms are held once, at the inquiry level, while origins for a part's own fields are held on that part's line, and the commercial terms never move into the line-scoped record. At both levels the object is named `field_sources`.